Curators at a science museum use an internal tool to gather background for new exhibits. Each request means skimming dozens of web pages, and one top-tier model does all of that skimming before it writes a brief.

A multiagent session in Claude Managed Agents (beta) splits the job into two tiers. Create the cheap worker first, because the lead's `multiagent` block needs the worker's ID. With the Python SDK:

```python
worker = client.beta.agents.create(
    name="Web researcher",
    model="claude-haiku-5-5",
    system="Answer exactly the question you are given and cite a source for every claim.",
    tools=[{"type": "agent_toolset_20260401",
            "default_config": {"enabled": False, "permission_policy": {"type": "auto"}},
            "configs": [{"name": n, "enabled": True} for n in ("read", "glob", "grep", "web_fetch", "web_search")]}],
)

lead = client.beta.agents.create(
    name="Research lead",
    model="claude-opus-5-6",
    system="Plan the brief. Delegate reading-heavy questions to Web researcher. When there are more questions than a few spawns can cover, start a workflow run that gives each to Web researcher.",
    multiagent={"type": "multiagent_20261001",
                "subagents": {"type": "enabled", "predefined_agents": [worker.id, {"type": "self"}],
                              "inline_agents": {"type": "disabled"}},
                "workflows": {"type": "enabled", "predefined_agents": [worker.id],
                              "inline_agents": {"type": "disabled"}}},
)
```

The ID is only a reference. The worker runs on its own model, prompt and tools, and its tokens are billed at Claude Haiku 5.5 rates, while Claude Opus 5.6 spends its tokens on planning, checking and synthesis. The SDK sets the `managed-agents-2026-04-01` beta header automatically.